A stack of survey answers has to be classified before a deadline, and the application currently makes one Claude API request per answer. Grouping several answers into each request is one way to get the job done earlier. Claude then sees a different input than before, with multiple items side by side, so the results need a quality check on the project's eval. The technique is called packing, or several items per request.